**`x-hardening` in the MCP tunnel Compose file**

`x-hardening` is the shared block in the reference `docker-compose.yaml` for a Claude Enterprise MCP tunnel. Each of the three services, `setup`, `mcp-proxy` and `tunnel-client`, includes it with `<<: *hardening`. The block sets the user, makes the container read-only, applies `no-new-privileges:true`, drops all capabilities and sets two logging options.

```yaml
x-hardening: &hardening
  user: "65532:65532"
  read_only: true
  security_opt:
    - no-new-privileges:true
  cap_drop:
    - ALL
  logging:
    options:
      max-size: "10m"
      max-file: "3"
```